`attachments` on a trace turn has a side effect in the full `/claude-api hillclimb` eval viewer: it turns off the inline-render toggle for fenced blocks in that turn's text. The rule is called "one slot per artifact". The output of the Claude app is listed a single time in `attachments`, and the response text is left as plain source. In the turn below, any fenced block inside `content` would have no "> Render" toggle.

```json
{"role":"assistant","content":"...","attachments":[{"kind":"html","ref":"v2/out/case_3.html"}]}
```